A help-desk technician at a university research center gets a ticket from a postdoc who cannot download or sign in to the lab's new AI analysis tool, although company login is already configured for other Claude products.

If the tool is Claude Science, the first thing to check is whether an admin has enabled it. Anthropic's adoption roadmap says account setup is the same SSO (single sign-on) and SCIM (user provisioning) work as for any other Claude surface, with one extra step: an admin must enable Claude Science before any user in the organization can download it or sign in.

The technician should ask the organization's admin to do this. On a Team plan, the switch is under admin settings → capabilities. On an Enterprise plan, the admin assigns a role that includes the Claude Science permission and then enables the capability.